**I'm reading the Zoom plugin's Fast Mode Node Example for Scribe. The JWT lasts an hour and is backdated slightly, and a new one gets made on every request. Have I got that right?**

You have. The `generateJWT()` function in that example takes the current Unix time in seconds, subtracts 30, and uses the result as `iat`, the issued-at claim. It then sets `exp`, the expiry claim, to `iat` plus 60 * 60 seconds, which is one hour:

```js
const iat = Math.round(Date.now() / 1000) - 30;
const exp = iat + 60 * 60;
```

The `POST /transcribe` handler begins with `const token = generateJWT();`, so each incoming request gets a freshly signed token for its call to Zoom Scribe, and no token is cached between requests.